An engineer running a live sports-commentary app uses fast mode and wants to stop the staging workspace from consuming too much of that capacity. The Set Workspace Rate Limits endpoint of Claude Platform's Rate Limits API covers this: a group whose `group.type` is `model_group` also accepts fast mode limits. There are two types. `fast_itpmca` is input tokens per minute, cache-aware, and `fast_otpm` is output tokens per minute.

They are accepted only where the list endpoints show them for the organization, so the engineer checks a list response first. An update in the Python SDK, using Admin API credentials:

```python
client = anthropic.Anthropic()

entry = client.organization.workspaces.rate_limits.update(
    "rlt_01NwFawrTvAijwqn8AjKVBPS",
    workspace_id="wrkspc_01JwQvzr7rXLA5AGx3HKfFUJ",
    limits=[{"type": "fast_otpm", "value": 50000}],
)
```

The first argument is the group's `rate_limit_id`, and 50,000 is an example value. Claude Platform on AWS doesn't offer setting workspace rate limits.